# Troubleshooting the Kotlin MCP tutorial client

These entries apply to the Kotlin chatbot from the Model Context Protocol (MCP) client tutorial, started with `java -jar build/libs/kotlin-mcp-client-0.1.0-all.jar` followed by the path to an MCP server.

**The JAR was built with `./gradlew jar`.** Rebuild with `./gradlew build` or `./gradlew shadowJar`. Those tasks produce the shadow JAR, which includes all dependencies.

**JDK version errors appear.** Make sure the installed JDK is 17 or newer.

**`Connection closed`.** Review the server path, then run the server command on its own to learn whether it starts.

**The server path is not accepted.** Confirm the path is correct, and switch to an absolute path when a relative one fails. The runtime has to be installed (java for Java, npm for Node.js, uv for Python), and the extension has to match (`.jar`, `.js` or `.py` respectively). On Windows, write forward slashes or escaped backslashes:

```bash
java -jar build/libs/kotlin-mcp-client-0.1.0-all.jar C:/projects/mcp-server/build/libs/server.jar
java -jar build/libs/kotlin-mcp-client-0.1.0-all.jar C:\\projects\\mcp-server\\build\\libs\\server.jar
```

**`ANTHROPIC_API_KEY is not set`.** Look at your environment variables.

**`Tool execution failed`.** The tool may depend on environment variables of its own, so verify that the required ones are set.

**Nothing happens after the first query.** A wait of up to 30 seconds is normal for the first response while the server initializes, Claude works on the query and tools execute. Do not interrupt the process. Responses after that are typically quicker.

**`[Stopped after 10 tool-use turns]`.** `MAX_TOOL_TURNS`, the limit on rounds of tool calls for one query, was used up while Claude was still requesting tools. Increase the limit or ask a narrower question.